A network team does not have to open any inbound firewall port when a Claude Enterprise organization deploys MCP tunnels. What the team must provide is working DNS and permission for specific outbound connections, such as TCP 443 to Anthropic's relay hostnames. This outbound-only requirement describes the MCP tunnel stack, whose components include `tunnel-client`, `setup`, and `mcp-proxy`.